**Inside and outside a Gate 3 yes**

In Chain 1 of the Claude for Manufacturing plugin, Gate 3 is where an estimator confirms the internal model of a customer's part. The plugin's `shared/approval-gates.md` draws the boundary of that confirmation as follows.

| Covered, because it was shown | Not covered |
|---|---|
| The model, by its document reference or the hand-entered feature list | A later drawing revision, which re-runs the design step and comes back to Gate 3 |
| The tolerances as read | The hours, derived after the yes and shown at Gate 4 with their basis |
| The datum assumptions, with every inferred datum named | The price, which is Gate 4 |
| The operation list | Cost-down ideas from the model, which stay internal and never go to the customer through any gate |
| The answers given to questions the model raised | |

Timing separates a confirmation from two things that resemble it. "Build it and go straight to the price" or "same as last time," said before the model or operation list was on screen, is generic continuation, meaning words that move work along without approving anything unseen. An explicit override is different again: the estimator may choose to quote on the unconfirmed model or operation list. That override is recorded with who gave it, and each hour it produces carries the label unconfirmed.

The record of a Gate 3 confirmation names the person who said yes. If no name has been offered, the skill asks for it in the same turn. It never takes one from the session account, an email address or git config, and when the person declines, the record reads `not given`.